Five kinds of resource can be the target of an RBAC Role permission as the Anthropic Terraform provider (public beta) reports it: `organization`, `connector`, `connector_tool`, `connector_scope` and `all_connectors`. A configuration should not expect the same identifier fields on every permission, since the fields that are present depend on which kind is involved. The provider models this as a tagged union, the `items.resource` attribute of the `anthropic_rbac_role_permissions` data source.